Ines runs developer tooling at a shipping company on Claude Enterprise. Several teams have their own Claude Code configuration, and she keeps a spreadsheet recording which team groups are configured and which one outranks another. It is usually out of date.

The Claude Code Managed Settings API can replace that spreadsheet. Its endpoint `GET /v1/organizations/claude_code/managed_settings/rbac_groups`, named List RBAC Group Claude Code Managed Settings, returns the organization's RBAC (role-based access control) Groups that have Claude Code managed settings. The groups come back highest precedence first, so the first entry on the first page is the top-ranked group.

This API is in beta and open to Claude Enterprise organizations only. Ines needs an organization-level Admin API key with the `read:claude_code_managed_settings` scope, and each request must carry `anthropic-beta: ce-claude-code-managed-settings-2026-10-06`.